# Shortening a long Claude conversation without breaking its thinking

An agent on the Claude Messages API accumulates thinking blocks, the `content` blocks that record Claude's reasoning. Work through these steps before trimming any of them.

**1. Consider trimming nothing.** The default is to append each response's `content` to `messages`, unchanged, as one assistant message. On a later user turn the API itself keeps or strips blocks according to the model, and you pay only for the kept ones.

**2. Check for a tool loop.** While you are returning tool results, all thinking blocks of the turn in progress must be sent. Omitting earlier turns' thinking is permitted only outside a tool loop.

**3. Leave no gaps.** With thinking in turns 1, 2 and 3, you can't drop turn 2's block while retaining those of turns 1 and 3. Within a run of blocks, removing part, changing the order or editing returns a 400 error.

**4. Recognize both block types.** This Python set identifies what must be preserved:

```python
REASONING_TYPES = {"thinking", "redacted_thinking"}
```

The second type holds encrypted data without text and can appear when reasoning is redacted for safety. Logic that preserves only `thinking` drops it with no warning, and the turn breaks.

**5. Spare another model's blocks.** After a model switch, the API removes unreadable blocks free of charge, while client-side stripping costs you a fallback credit. History with no thinking block at all is valid under adaptive thinking.

**6. Avoid two shortcuts.** Folding old thinking blocks into a `user` message triggers a 400 error, and so does attaching `cache_control` to a thinking block.